**Skill Campfire**

Skill Campfire is a plugin listed in the Claude marketplace. It takes the skills that a user has installed in Cowork and presents them as living characters. The listing describes these characters as gathering around a virtual campfire, where they hang out, joke, argue and bond. The cast is drawn from the user's own installed Cowork skills.